Each request from a tabletop role-playing companion carries the same long, cached campaign sourcebook. After a bulk run, the developer resends the declined encounter descriptions to a second model and searches the declined results for some token that would offset caching the sourcebook again.

There is none to find. A refusal in Claude Message Batches, which arrives as a `succeeded` result with the stop reason `refusal`, comes with no credit token: fallback credit doesn't apply to batch refusals. The retry on another model therefore pays to write any cache again.

For this app, that means the retry code has no token to read or pass along, and the budget for a retry should include writing the sourcebook to the cache a second time. The retry itself is still the developer's job, since batches have no server-side fallback.